Diego added a summary line to his data team's plugin catalog for Claude Code. The catalog loaded with no complaint, yet the summary never reached users. His file contained this line:

```json
"descripton": "Plugins for the analytics team"
```

The key is misspelled. Claude Code ignores an unknown top-level key or plugin-entry key in `marketplace.json`, the file that defines a plugin marketplace, rather than rejecting it. A typo therefore loads silently, and a successful load says nothing about whether every key was recognized.

The tool for catching this is the validate command:

```bash
claude plugin validate <path>
```

It reports each unknown key as a warning. Diego reads the warnings, corrects the key to `description`, and runs the command again after later edits to either top-level keys or plugin entries.